`has_more` and `next_page` are the pagination fields in the response of List RBAC Groups (`GET /v1/organizations/rbac_groups`), a beta Claude API endpoint open to Claude Enterprise organizations only. `has_more` is a boolean that indicates whether more results exist in the requested page direction. `next_page` is a string or null; it carries the token that the subsequent request supplies as its `page` query parameter to retrieve the next page. In an example response they appear as:

```json
"has_more": false,
"next_page": "eyJjdXJzb3IiOiAicmJhY19ncm91cF8wMSJ9"
```